A bakery chain's sales dashboard sends monthly spreadsheets to an agent and expects a finished summary document back. The developer currently pastes rows into the prompt and scrapes the result out of the agent's reply text. With Managed Agents, the Files API handles both directions. It uploads and manages files for use as session resources, and it downloads files the agent wrote to `/mnt/session/outputs/`.

On the way in, the spreadsheet is uploaded with `POST /v1/files` so that it can serve as a session resource. On the way out, the agent saves its summary under `/mnt/session/outputs/`. The dashboard finds it with `GET /v1/files?scope_id=...`, which limits the list to one session's output files, and fetches the content with `GET /v1/files/{id}/content`. The same API reads metadata through `GET /v1/files/{id}` and removes files through `DELETE /v1/files/{id}`. SDK methods for these operations live under `client.beta.files`.